**I assume I need to call `connect()` before my Zoom sidebar app can message its camera overlay?**

You don't. With the Zoom Apps SDK's Layers API, the sidebar app and the camera or immersive app are separate instances, and `postMessage` works between instances of the same app. The Layers API reference in the Zoom plugin from Anthropic's knowledge-work-plugins repository states that `connect()` is not required for this app-to-app messaging. One side sends with `postMessage()` and the other listens for `onMessage`:

```javascript
// Sidebar instance
zoomSdk.postMessage({ command: 'update-overlay', text: 'Q&A Time' });

// Camera instance
zoomSdk.addEventListener('onMessage', (eventInfo) => {
  if (eventInfo.command === 'update-overlay') {
    document.getElementById('overlay-text').textContent = eventInfo.text;
  }
});
```